A woodworker who posts build videos to YouTube and shorter cuts to Instagram and TikTok is tired of juggling a different research habit for each platform. She already uses Claude and wonders whether it can be connected to something that covers all three at once.

The Claude marketplace has a listing for vidIQ, whose tagline reads "Research and create for YouTube, Instagram & TikTok." According to that listing, vidIQ gives Claude access to creator intelligence and content workflows across YouTube, Instagram and TikTok. The tagline names the two halves of the offer, research and creation, and the three platforms it names are the same three on which she publishes.

To set it up, she opens the vidIQ page in the marketplace and selects the "Add to Claude" button, which opens in a new tab.